Having chosen a secret key over the browser sign-in, a developer of a bike-share rebalancing tool assumes she can ignore Anthropic's command-line program altogether. Then she reaches the command-line examples for getting started with Claude Managed Agents (beta) and has nothing to run them with. Authentication and tooling are separate matters. An API key replaces `ant auth login`, but running the CLI examples still requires the `ant` CLI to be installed. On her Linux machine the setup is two commands:

```bash
curl -fsSL https://platform.claude.com/install/ant.sh | sh
export ANTHROPIC_API_KEY="sk-ant-..."
```

The first installs `ant`, and the same script works on macOS and WSL. The second sets her key for the current shell session. Since the CLI reads `ANTHROPIC_API_KEY` automatically, she can run the examples without signing in through the browser.